**Prompt caching: the lever to enable before the rest**

Prompt caching should be switched on ahead of every other cost lever on Claude Platform. The reason is the default behavior of agentic tasks: each turn resends the system prompt, the tool definitions and all earlier turns. As the conversation grows, task cost rises with roughly the square of the number of turns. Across Anthropic's internal measurements, caching was usually the largest lever.